At an auto-repair chain, Claude converts mechanics' notes into structured estimates. Two developers built this differently: one wrote the desired shape out as a plain dictionary, and the other passed a model class to a helper. Both use the same argument name, and the team cannot tell which calls the move to `anthropic` Python SDK 1.x touches.

The value passed to `output_format` decides it:

```python
output_format={...}   # raw dict: affected by the 0.x to 1.x upgrade
output_format=Model   # helper argument: unchanged
```

A search with `rg -n -F 'output_format'` returns both forms together, so each hit must be read and sorted. Raw dicts go on the list of edits. Calls that pass a model class as the helper argument keep working as written and stay as they are. A blanket find-and-replace on the name would wrongly alter the helper calls.